**Q: What happens if I dispute an MCP conformance test and the maintainers and I simply can't agree on what the spec means?**

SEP-2484, the Model Context Protocol proposal created 2026-03-27, expects most disputes to end in normal issue triage: the test gets fixed, the spec gets clarified, or the dispute is closed with a rationale. When the disagreement is fundamental, either you or the conformance maintainers may escalate to the Core Maintainers for a ruling without the other side's consent. Joint escalation is preferred, because the aim is to resolve the ambiguity rather than win the argument. A SEP's sponsor can use the same escalation path if a scenario PR is blocked on non-technical grounds.